**Screening contest entries for machine-made pictures**

Kenji is building the submission portal for a wildlife photography contest. The rules ban pictures made by image generators, so he drafts a step that sends each entry to Claude through the Claude API with the question "Was this made by AI?" and disqualifies anything that gets a yes.

That step should not ship. Claude has no ability to establish whether a picture was AI-generated, and an answer it gives to that question may be wrong. Anthropic advises against depending on Claude to spot fake or synthetic images. A gate built this way could throw out real photographs and admit generated ones.

Kenji removes the check and leaves authenticity decisions to the contest's judges. He keeps Claude for work within its image understanding, such as describing what each entry shows so that submissions can be sorted into categories.